**Reading `attempt` on `claude_code.api_error`**

The `attempt` attribute on Claude Code's `claude_code.api_error` OpenTelemetry event counts attempts at an API request. If a request uses up all of its retries on a transient error, the value is at most one above the effective retry limit, which gives 11 with the default `CLAUDE_CODE_MAX_RETRIES` of 10. A smaller number doesn't prove that retries remained. Claude Code restarts `attempt` at `1` whenever it re-issues the request after a streaming failure.